**The S3 reference session store adapter**

The S3 adapter is the Claude Agent SDK's reference `SessionStore` for object stores. It lives at `examples/session-stores/s3` in the TypeScript SDK repository and in `examples/session_stores/s3_session_store.py` in the Python one. Every call to `append()`, which delivers a batch of transcript entries, writes one part file. To rebuild the transcript, `load()` lists the parts, sorts them, and concatenates them. The adapter is example code to copy and adapt rather than a published package.